**Q: Ballpark cost per task for a Claude Opus terminal agent?**

Anthropic's Terminal-Bench 3 runs give one reference point. On this public terminal-agent benchmark, Claude Opus 4.7, Claude Opus 4.8, and Claude Opus 5 each spent between $8 and $15 USD per task. The runs used Claude Managed Agents at `high` effort, with a custom shell tool and a custom file editor tool. Costs reflect what a customer would be billed at list prices with the 5-minute prompt cache lifetime.

One detail affects Claude Opus 4.7 specifically: 11 of its 148 attempts ended because it reached its output cap.